**Up and Down in a multi-line `Input` of a Claude Code mod**

A multi-line `Input` is a text field that a Claude Code mod draws with `rows` set to 2 or more, available in Claude Code v2.1.301 or later. In the terminal, Up and Down move between the field's rows. From the first and last row, they move to the control before or after the field. The controls a mod can draw are `Button`, `Input`, and `Select`.

```javascript
Input({ key: 'note', label: 'Note', placeholder: 'Write a note', rows: 4, onSubmit: () => {} })
```